**Q: If I describe my database lookup as a tool in the Claude API, Claude will go and query the database itself, won't it?**

Not in an agent loop that you write. You own the loop and the tools, and Claude owns the reasoning. Claude responds with a request to use a tool you defined, then your code executes it and sends the result back. A small Python dispatcher does the job:

```python
def run_tool(name, tool_input):
    if name == "get_weather":
        return f"Weather in {tool_input['city']}: 95F, sunny"
    raise ValueError(f"Unknown tool: {name}")
```

This version is a hardcoded lookup for a demo weather tool. In a real app, `run_tool` is where your code would hit your database or call an API.